The Zoom Workforce Management API has 12 endpoint operations, according to `workforce-management.md`, the reference file in the Zoom plugin of Anthropic's `knowledge-work-plugins` repository. An operation is one HTTP method on one path, and these 12 are spread over 9 path templates. They are grouped under 5 tags: Forecasts has 2 operations, Imports has 2, Organizational Groups has 5, Reports has 2 and Schedules has 1.